**A customer's OAuth access token for code outside your control**

A customer's own OAuth access token, in Claude Platform's Linked billing (beta), can bill exactly one customer: the one whose connection produced it. It is the credential a Linked billing app bills with when code that you don't fully control calls Claude on that customer's behalf, for example an agent running in a sandbox. An app that bills through these tokens needs **Offline access** turned on, which is the app setting that makes refresh tokens available.